Forced waiting is a pitfall in coding agents that let Claude Fable 5.1 delegate to subagents, the helper agents that take on pieces of the work. It occurs when the harness, the code running the agent, makes the lead agent stop until each subagent has finished. Avoid it: on coding tasks, letting the lead continue while subagents run lowers average time to completion. The model may still often wait by its own choice.